**Q: Defining a typed struct for the Claude API's federation token response. Field names and types, please.**

The Workload Identity Federation (WIF) exchange at `POST /v1/oauth/token` returns a standard OAuth 2.0 token response as defined in RFC 6749 §5.1. Your struct needs four fields:

| Field | Type | Meaning |
| --- | --- | --- |
| `access_token` | string | Short-lived Anthropic token, prefixed `sk-ant-oat01-` |
| `token_type` | string | Always `Bearer` |
| `expires_in` | integer | Seconds until the token expires |
| `scope` | string | OAuth scope granted by the matched federation rule |

Only `expires_in` is numeric, and it counts seconds remaining instead of giving a timestamp. To use the token, place the `access_token` value in the header:

```
Authorization: Bearer <token>
```